Indicators of a significant deficiency, as listed by the audit-support skill in Anthropic's finance plugin for SOX control evaluation, number four. The deficiency could result in a misstatement that is more than inconsequential but less than material. The likelihood of a material misstatement is more than remote but less than reasonably possible. The control is a key control and compensating controls do not fully mitigate the deficiency. Individually minor deficiencies combine to represent a significant concern.